**Q: I assumed `query()` in the Claude Agent SDK would hand back one answer, but my loop receives lots of objects, including "user" messages that I never sent. Is something broken?**

Nothing is broken. A `query()` call in the Claude Agent SDK, in TypeScript or Python, streams messages while Claude works instead of returning a single reply. Expect four kinds:

- a system init message
- assistant messages
- user messages that carry tool results
- a final result message with the session outcome

The user messages that surprised you are the third kind: they deliver the results of tool calls. Look at the assistant messages for Claude's replies, and at the final result message to learn how the session ended.